**How to benchmark agent frameworks for web automation, following Freedom Forever's method**

Freedom Forever, a residential solar installer, selected its agent framework with a formal benchmark. The steps below retrace its procedure as told in Anthropic's case study.

1. **Test the hardest problem.** The team centered the benchmark on automating permit submissions on third-party websites.
2. **Reproduce the obstacles on sites you control.** It created eight internal mock sites covering simple single-page forms, multi-step workflows, iframes, shadow DOM elements and blocking interfaces such as cookie consent and pop-ups.
3. **Repeat every test.** Each site was run five times.
4. **Check the output.** What each framework submitted was compared against expected results, and video recordings were used to verify accuracy.
5. **Weigh cost with success.** Claude Agent SDK passed 39 of 40 runs, a score of 97.5%. VP of Product Rob Richardson said, "Other frameworks hit 20–60% at higher cost."
6. **Find the cause of each failure.** Richardson traced the one miss to test conditions: "The single failure was a rate limit issue from running dozens of parallel agents, not the agent itself."
7. **Record the effort of building.** Apart from performance, Freedom Forever found Claude Agent SDK the easiest framework to build on. Developing the benchmark and running the tests took about three weeks, and the first production agents launched two weeks later.

These scores come from the company's own internal benchmark, so they describe performance on its eight mock permit sites.